**Our PMM team keeps its competitive content in Klue. I assumed Claude could only read from it and any edits would still have to be made by hand. Is that right?**

No. According to Klue's listing in the Claude marketplace, PMMs using Klue's MCP can directly update content in Klue via Claude, so the connection is not read-only. The same listing gives PMMs two research uses as well: analyzing win-loss patterns and competitive signals, and researching voice of buyer. The connector's tool list matches the editing claim, since it includes create, update and delete tools for both cards and battlecards, such as `klue-cards_update_card` and `klue-cards_update_battlecard`.